**Q: Where do I tell the demo's agent which AWS resources to create, and what file comes out of it?**

In `anthropics/riv2025-long-horizon-coding-agent-demo`, that belongs in the `cdk_stack` part of a project's build plan, as laid out by `BUILD_PLAN_TEMPLATE.md`. It lists the resources that the CDK stack should create: API Gateway (HTTP API or REST API), Lambda functions with their handlers and routes, database tables (DynamoDB tables, GSIs, or RDS instances), S3 buckets if needed beyond the preview bucket, IAM roles and policies, and any other AWS resources. The template says the demo's agent will write the result to this path:

```
infrastructure/lib/{project}-stack.ts
```

It therefore asks the author to include enough detail for the agent to implement the full stack.